# Questions and answers: connecting an existing store to the Shopify plugin for Claude

**Can a merchant with a Shopify store already in operation use the plugin?**
Yes. The plugin's listing invites such merchants to connect their store, and it names what follows from doing so: managing inventory across locations, creating discount codes, reviewing orders and customer details, and pulling analytics on the store's performance.

**Which tools relate to inventory?**
There are two, `get-inventory-levels` and `set-inventory`.

**What is available for orders and customers?**
Orders have `list-orders` and `get-order`. Customers have a single tool, `list-customers`.

**Is there a tool for discounts?**
The plugin provides `create-discount`, and creating discount codes is one of the tasks that the listing names for a connected store.

**How does analytics appear in the tool list?**
It appears as `run-analytics-query`, the one tool with "analytics" in its name.

**Does the plugin include anything for GraphQL?**
Four tools carry GraphQL in their names: `graphql_schema`, `graphql_query`, `graphql_mutation` and `validate_graphql_codeblocks`. All four are spelled with underscores, whereas the order, customer, inventory, discount and analytics tools above are spelled with hyphens.

**How many tools do these answers cover?**
Eleven. Seven serve orders, customers, inventory, discounts and analytics, and four belong to the GraphQL group.